**Can one mark on our app-wide user profile cover all customers?**

*We have a single Claude Platform user profile for our whole application. A customer has no Enterprise Frontier Safeguards (EFS) status because nobody marked them. Marking the shared profile looks quicker.*

No. A user profile for your whole application must not be marked. The mark belongs on the individual customer's user profile, and it depends on a condition: you found that customer eligible for EFS. If you did, and they have no mark, create and mark their user profile. If you haven't found them eligible, leave them unmarked, even though their `programs.efs` status is `null`. Should the status remain `null` once an eligible customer is marked, take it to your Anthropic account team.